`stop_reason: "tool_use"` can be handled uniformly in a Claude Messages API loop, even when a server tool such as web search is waiting to run. Each time, send the assistant content unchanged, a user message made only of `tool_result` blocks (one per client tool call), and the same `tools`. The API adds the results to Claude's unfinished turn, runs the waiting tool, and continues. Afterward, keep the first response, the `tool_result` message, and the next response as three separate messages in that order. A returned `container` ID, or `mcp_servers` for a waiting `mcp_tool_use` block, must also be sent.